**Using `actions/github-script` already. What would the step look like that saves GitHub's OIDC token for Claude?**

Two calls do the work: `core.getIDToken(audience)` fetches the signed identity token, and `fs.writeFileSync` stores the JWT in a file.

```yaml
- name: Fetch GitHub OIDC token
  uses: actions/github-script@v8
  with:
    script: |
      const fs = require('fs');
      const token = await core.getIDToken('https://api.anthropic.com');
      fs.writeFileSync('/tmp/gha-jwt', token);
```

This JavaScript step has the same capability as calling `ACTIONS_ID_TOKEN_REQUEST_URL` with curl, so choose by preference. The job still needs the `id-token: write` permission, as GitHub issues tokens only to jobs that request them. Workload Identity Federation then exchanges the JWT in `/tmp/gha-jwt` for a short-lived Anthropic access token, which the job uses to call the Claude API.